"A reader who verifies everything verifies nothing" is the argument for not marking all model-knowledge citations with one blanket "verify" label. Splitting them into three tiers, `[settled]`, `[verify]` and `[verify-pinpoint]`, is meant to show reviewers where the real checking lies. Every citation must carry a tag showing its source, and removing or merging the tags is forbidden. These instructions come from the reg-gap-analysis skill in the privacy-legal plugin of Anthropic's claude-for-legal GitHub repository.